**Briefing: the SAP Fiori MCP Server connector for Claude**

The SAP Fiori MCP Server is a connector in the Claude marketplace. Its listing sits at claude.com/marketplace/plugins/sap-fiori-mcp-server-connector and carries an "Add to Claude" link. The listing states the purpose in one sentence: "Generate and adapt SAP Fiori elements applications with AI coding assistants." That sentence names two activities, generating an application and adapting one, and both concern the same kind of software, SAP Fiori elements applications.

Three layouts are named as supported. The first is List Report, the second is Object Page, and the third is Flexible Column.

The connector's tools are its named operations, and there are nine of them. In the order that the marketplace listing gives them, they are:

1. `search_docs`
2. `list_fiori_apps`
3. `list_sap_systems`
4. `download_odata_service_metadata`
5. `generate_fiori_app_odata`
6. `generate_fiori_app_cap`
7. `list_functionality`
8. `get_functionality_details`
9. `execute_functionality`

The sequence opens with `search_docs` and closes with `execute_functionality`. The two tools whose names begin with `generate_fiori_app` stand next to each other in fifth and sixth place, and they differ only in the final word, `odata` or `cap`. The last three entries all contain the word `functionality`, paired with the verbs `list`, `get` and `execute`.